**Languages supported by Claude's voice mode**

Voice mode, for spoken conversations with Claude, supports the following languages on all plans, on Claude Mobile, Claude Desktop, and the web: Amharic, Arabic, Belarusian, Bosnian, Bulgarian, Cantonese, Catalan, Chinese (Mandarin), Croatian, Czech, Danish, Dutch, Egyptian Arabic, English, Estonian, Finnish, French, German, Greek, Hebrew, Hindi, Hungarian, Indonesian, Italian, Japanese, Kannada, Korean, Latvian, Macedonian, Malay, Marathi, Norwegian, Persian, Polish, Portuguese, Romanian, Russian, Serbian, Slovak, Slovenian, Spanish, Swahili, Swedish, Tagalog, Tamil, Telugu, Thai, Turkish, Ukrainian, and Urdu. Languages other than English are in beta.